**Q: I'm documenting our Claude setup for the legal ops team. Which tools in the Mitratech Legal plugin relate to invoices and approvals?**

Five tools in the Mitratech Legal plugin's Claude marketplace listing fall into those two areas. On the invoice side there are `get_invoice_line_items`, `invoice_review_bundle` and `get_timekeeper_rates`. For approvals there are `list_approval_requests` and `get_approval_request`. They sit alongside the capabilities the listing describes for Mitratech TeamConnect: Claude can review invoices and their line items, look up timekeeper rates and hours, and list the approval requests waiting on the signed-in user.